**Q: Need to file an access request before adding `anthropic_external_key` to our Terraform on Google Cloud. What role do I ask for?**

Ask for `roles/claude.admin`. On Claude Models on Google Cloud (Anthropic managed), the Anthropic Terraform provider's resources that act on your entire organization need that role. `anthropic_external_key` is one such resource, and `anthropic_workspace` is another, so the same request covers you if you later create workspaces from Terraform.

Make sure the role goes to the right identity. With `platform = "google_cloud"`, the provider authenticates with Application Default Credentials, so the account to name in your request is the one behind those credentials wherever Terraform runs. That account needs an IAM role on the project in any case; the organization-wide resources are what make `roles/claude.admin` necessary.